Both places where people adjust Claude Tag by hand, claude.ai and Slack, can be restricted with one setting. The choice is made at the organization level, and the person who makes it is an organization owner. Most manual changes are then refused in both products, with a list of exceptions still permitted. This control is Claude Tag read-only mode, which supports pipelines built on the Claude Tag API (beta, limited to Claude Enterprise organizations).